**Moving from the Claude API to a cloud provider: do we lose tool search?**

*We rely on the tool search tool for on-demand tool loading and are comparing deployment options. Which ones keep it?*

Tool search is offered on all models through the Messages API on the Claude API, Amazon Bedrock, Claude Platform on AWS, Microsoft Foundry, and Claude Models on Google Cloud in both its Anthropic managed and Google managed forms. Two exceptions could affect a migration. On Amazon Bedrock's `bedrock-runtime`, tool search works with the InvokeModel API only, so code built on the Converse API can't use it. Managed Agents doesn't offer tool search at all, which matters if the move also changes how you run your agent.